**Decision guide: choosing a runner for a Claude app eval**

Teams usually want an eval when a change to their Claude-powered application is close, such as a move to a new model, a rewritten prompt or an added tool, and they need evidence on whether the change helped. An eval has three parts: a set of input examples, a way to run the app on each input, and a way to grade each output. The middle part is called the runner, and its form is a choice that the `/claude-api build-eval` workflow in the `claude-api` skill makes by reading how the codebase is already organized.

| What the repository looks like | Runner that fits |
|---|---|
| Nothing points to a particular form | A plain Python script, which is the usual choice |
| Checks are already written as pytest tests | A pytest suite |
| The team's tooling consists of command-line programs | A CLI |
| The stack is built some other way | Whatever form suits that stack |

One option is excluded in every row: imposing a framework on the project. The eval is fitted into the structure that exists.

This choice deserves less attention than two other questions. Does the app's owner look at the inputs and agree that these are the cases they care about? Does the owner look at the grades and agree that they measure the right thing? The exact shape of the eval matters much less than those two answers. A short script whose cases and grades the owner accepts serves the purpose better than a carefully structured pytest suite whose cases the owner does not recognize as important.